**Notifications waiting in a remote session's queue**

A pull-request comment or similar item can be placed in a remote session's notification queue, and the Claude Compliance API transcript lists it even if the session never read it. Its presence in the transcript therefore does not show that it was read. A value such as `github_webhook` in `origin` tells where the item came from, and `queued_at` gives the queue time in RFC 3339 format, or null if the server recorded none. Such an entry has a `delivery` object whose `type` is `queued_notification`.